On-demand compaction requests have a short list of settings to omit. When a Claude API request includes `"compaction": {"type": "summarize"}` (beta `compact-2026-09-04`) to get earlier messages summarized, the API rejects it if any of these is present:

- `output_config.format`
- `stop_sequences`
- a `tool_choice` whose type is `any` or `tool`

For `tool_choice`, those two types are the ones that trigger the rejection.